**Questions and Answers: People, AI Tools and Maturity in Code Modernization**

*Is technical skill enough to modernize legacy code?*
Not according to Anthropic's guide The Code Modernization Playbook. Its Chapter 07, "Getting started with code modernization," says success also requires strategic planning and honest assessment of organizational capabilities. Current state, available resources and potential roadblocks must be understood beforehand, so that the result is business value rather than additional technical debt.

*How can an organization tell where its practices stand?*
The playbook presents a modernization maturity model with four distinct levels that organizations typically progress through. Each builds on the one before it. The levels help an organization assess its current state and chart a path toward more effective modernization practices.

*What role does the playbook give AI tools?*
It recommends treating AI as a thought partner in architectural discussions that go beyond simple code generation. Agentic coding tools like Claude Code, it says, are particularly strong at teaching concepts, debugging complex issues and supporting long-form thinking about system design, and they explain the reasoning behind architectural decisions.

*Can only codebase experts contribute?*
The playbook says these tools let newer developers architect systems and perform modernizations without expert-level understanding of the codebase, allowing all team members to contribute meaningfully.

*Which other benefits does it claim?*
It names two. Automatic edge case discovery and test generation improve quality while reducing manual burden. Quick exploration of design alternatives lets teams evaluate multiple approaches and understand their trade-offs before committing to implementation.